For searching car rentals from Turo's hosts through Claude, the Claude marketplace offers the Turo plugin, and its list of tools has a single entry. That entry is `search_vehicles`. No other tool is named on the plugin's page on claude.com, which presents the plugin as a way to search Turo's inventory with Claude.